**Terse one: Managed Agents session event stream and ZDR. Any exceptions?**

One. The session event stream of Claude Managed Agents (beta) is not eligible for Zero Data Retention (ZDR), and the sole exception is self-hosted Managed Agents under Legacy ZDR. Both parts of that condition apply: the deployment is self-hosted, and it falls under Legacy ZDR. Outside that case, treat the feature as not ZDR-eligible. Keep in mind as well that sessions are stateful resources. A session's transcript persists until you delete it, so removing a transcript is an action you take and not something that follows from closing your stream.